**From one round of skill evals to the next**

Turning a finished round of Agent Skill evals into a better skill starts with an LLM, which receives the current `SKILL.md` plus the evidence gathered (failed checks, reviewer comments, run logs) and suggests edits. You examine those edits and apply them. Every test case then runs again, with results written to a fresh `iteration-<N+1>/` directory, after which the outputs are graded and aggregated. A person reviews them, and the cycle begins again. These five steps form the eval iteration loop.